To keep the bill down, the developer of a knitting-pattern assistant batches uploads once a week and avoids checking which patterns are already stored. He assumes each of those calls costs money, while questions about a stored pattern are cheap.

Billing for the Claude Files API works the other way around. File operations, meaning upload, list and delete, are free. The charge comes when a Messages API request references a file by its `file_id`: the file content used in that message is billed as input tokens.

He can upload patterns as they arrive and list them whenever he likes, for example in Python:

```python
for f in client.files.list():
    print(f"{f.id}: {f.filename} ({f.size_bytes} bytes)")
```

His cost estimate should focus on how much pattern content goes into messages and how many messages include it.